A chess-tournament pairing service reads the player's details out of the login token and seats the player at once. A volunteer maintainer points out that nothing in the code establishes where the token came from, so a token typed up by anyone would work.

Sign in with Claude, a beta service, provides the proof as a signature. Anthropic signs each ID token, with ES256 or RS256, so that the app can confirm that the token is real and came from Anthropic. The service should verify that signature first, either through a library or by hand with the keys from the `jwks_uri` in the discovery document.

A passing signature is one of two checks. After it passes, the service still has to check the ID token's claims, the values that the token carries, before it seats the player.